**Our Owner never touches the cluster. How much of the MCP tunnel check lands on her?**

*I run the tunnel stack for our Claude Enterprise organization, and I'd like to tell her in advance what she'll be asked to do.*

She has two jobs, and the commands are yours. You print the fingerprint of the certificate authority (CA) for each install of the tunnel. Next, she helps you add any other CA that a proxy might still serve. One trigger for that is an install whose fingerprint she doesn't find under **Certificates** on the tunnel's page. Finally, you give her the finished list, and she compares **Certificates** with it and checks each token. If her account could be compromised, secure it before the check begins.